**Q: This is driving me a bit mad. My Zoom RTMS app connects fine, then drops at random, and sometimes my logs show two connections for the same stream. What's going on?**

Your webhook handler is probably too slow. The RTMS troubleshooting guide in the partner-built Zoom Plugin for Claude explains the chain of events. When the handler that receives Zoom's webhook takes too long to respond, Zoom retries it. That retry creates a second connection. Zoom RTMS allows only 1 connection per stream, so the second connection kicks out the first.

One cause therefore produces both of your symptoms, the random disconnections and the duplicate connections. The guide's fix is to send the 200 response immediately, before doing any processing.